**Our forum uses Claude to block bad posts, and right now people just see "rejected." They keep emailing support. What should we show them?**

Give them informative, constructive feedback. In production, when Claude-based content moderation blocks user input or flags a response, the user should learn why the message was flagged and how to rephrase it appropriately. Anthropic's Python moderation examples handle this with an `explanation` field: the prompt asks Claude for a JSON object containing `violation`, `categories` and `explanation`, with the last included only when there is a violation. With the parsed JSON stored in `assessment`:

```python
contains_violation = assessment["violation"]
explanation = assessment.get("explanation") if contains_violation else None
```

Use that text for your feedback in place of the bare rejection notice.